**When a streamed block ends early**

Kenji builds a live writing assistant in Ruby that streams Claude's output to the browser. His handler treats every finished content block as whole, and he wants to label text that was cut off instead of presenting it as final.

Streaming in the Anthropic Ruby SDK began handling incomplete blocks and replayed output in version 2.25.0 (2026-12-22). The signal is on the event that marks a block's end: for a block that was cut off, `ContentBlockStopEvent#content_block` is an `incomplete_*` block, one whose type name starts with `incomplete_`.

Kenji upgrades to 2.25.0 and inspects `content_block` on each `ContentBlockStopEvent`, routing `incomplete_*` blocks to a separate branch. His type checker can follow along, because the SDK's RBI and RBS types, its Ruby type signatures, include those blocks.